A paraplanner wants something he can print for a couple's second meeting, but the folder from their intake holds only markdown text files. That is the default of the prospect-intake skill in Anthropic's Claude for Financial Advisors plugin, which writes each output as its own markdown file. At the end, after handing the files back, the skill has Claude ask the advisor whether they'd like the prospect-facing pieces converted to .docx or .pdf. Those pieces are the Prospect Summary (A) and the What-to-Expect Memo (C), whose versions for the prospect are the redrafts from the `/compliance` review. Claude is told to create neither format unless the advisor asks, so a printable copy depends on the advisor requesting it. The Analyst Handoff (B), written for the firm's analyst team, stays internal, and markdown is fine for it either way.